The backend of a chat assistant for gardeners has a hand-written loop that catches declined requests and resends them to another model. Its maintainer wants to delete the loop and hand the retry to the platform.

Server-side fallback, a beta feature on supported platforms, fits when the primary model is Claude Opus 5.6. Send the `server-side-fallback-2026-07-01` beta header and set `fallbacks` in the Messages API request (`Fallbacks` in C# and Go). The parameter takes either a list of permitted models or the value `"default"`. The permitted models are `claude-opus-5-5`, `claude-opus-5`, and `claude-opus-4-8`.

Choosing `"default"` lets the refusal's category, reported in `stop_details.category`, decide which model takes the request. A category without a default model leaves the refusal standing, so the backend still needs to check for `stop_reason: "refusal"`.